**I heard the Managed Agents PM tracks developer feedback with several agents working at once. Is that right?**

That's correct. Jess Yan's developer sentiment monitoring agent, built on Claude Managed Agents, has the pre-built web search tool and guidance on focus areas. It scans a specific list of domains for the latest developer feedback and reports back on common themes. Because there is so much content to analyze, the agent fans research out to multiple agents running in parallel, waits for their results, and then synthesizes the findings. Yan, who is the product manager for Claude Managed Agents, describes this agent in her claude.com article "Product development in the agentic era."